# How to map a SQL claims database for the fraud-detection skill

These steps follow `LOAD-CLAIMS.md` from the fraud-detection skill in anthropics/healthcare, for a payer whose claims sit in Postgres, Snowflake, SQL Server, BigQuery or Oracle. The procedure is done once per payer. Its product is a re-runnable, validated ingest and a `.duckdb` path that the skill's detection sweep reads. Claude, as the LLM, handles the mapping, and the detectors remain deterministic.

1. **Get read access.** Claude asks for a read-only connection string, or for `psql` or `sqlcmd` credentials.

2. **Sample the tables.** DuckDB provides native scanners for most of these databases, so one command attaches the database and shows 100 rows:

   ```
   duckdb -c "ATTACH '<conn>' AS src; DESCRIBE; SELECT * FROM src.<t> LIMIT 100"
   ```

3. **Write the mapping.** The file is `~/.claude/data/healthcare/fraud-detection/ingest/<payer>/mapping.md`; the environment variable `$CLAUDE_HEALTHCARE_DATA` can stand in for the parent `~/.claude/data/healthcare`. It covers every column of the canonical schema, `claims-schema.sql`. Each column gets either the payer-side expression that fills it or the entry `NULL — not present in source`.

4. **Handle useful extra fields.** A payer table may hold something the detectors could use that the schema lacks, such as `place_of_service`, `taxonomy_code` or `drg`. Claude proposes an `ALTER TABLE … ADD COLUMN …` statement, appends it with a comment to `claims-schema.sql`, and records it in `mapping.md`. Existing columns are never renamed or dropped, because the detectors depend on their names.

5. **Get sign-off.** Claude shows `mapping.md` to the user. This is the design review, and the converter is written only after the user approves the mapping.